# Who does what in a long Claude API conversation: client and server

Unless an application uses a message thread, the Claude API remembers nothing between requests. The client holds the conversation and resends all prior `user` and `assistant` turns in `messages` with each call, so the input gets longer as the chat goes on.

Compaction hands one part of that problem to the server. It is a beta feature, available on Fable / Mythos 5/5.1/5.2, Opus 4.6+ and Sonnet 4.6+. When input tokens reach the compaction trigger, 150K by default, the server summarizes the earlier context automatically. The client neither writes the summary nor picks the turn on which it happens.

The client still has to store what comes back. The API returns a `compaction` block, and subsequent requests must include it. Saving the complete `response.content` as the assistant turn meets that requirement, while saving the extracted text alone loses the block.

In TypeScript the client's share fits in one function, which sends identical options on the first turn and the hundredth:

```typescript
import Anthropic from "@anthropic-ai/sdk";

const client = new Anthropic();
const messages: Anthropic.Beta.BetaMessageParam[] = [];

async function chat(userMessage: string): Promise<string> {
  messages.push({ role: "user", content: userMessage });

  const response = await client.beta.messages.create({
    betas: ["compact-2026-01-12"],
    model: "claude-opus-5-6",
    max_tokens: 16000,
    messages,
    context_management: {
      edits: [{ type: "compact_20260112" }],
    },
  });

  messages.push({ role: "assistant", content: response.content });

  const textBlock = response.content.find(
    (b): b is Anthropic.Beta.BetaTextBlock => b.type === "text",
  );
  return textBlock?.text ?? "";
}
```

The two uses of the response differ: the history receives every block, and the caller receives only the text.